**If my request to Claude Sonnet 5 has no thinking setting at all, is that the same as thinking off?**

It isn't. Leaving the setting out of the request means Claude Sonnet 5 uses its default thinking behavior, and thinking can still appear. Anthropic's answer-format test on August 18 and 19, 2026, shows this. It ran a 20-issue triage job with prompt caching on and no thinking setting, under one-line, two-line and memo instructions. About half of the responses included thinking. Those thinking tokens were counted as output tokens, so a cost estimate built only from the length of the visible answer would come out low for those responses.